Mei, a data engineer, has just pointed Claude Code at Mantle, the Amazon Bedrock endpoint that serves Claude models through the native Anthropic API shape. She is about to copy a model name from some old notes, version ending included, and stops to check whether it is written the right way.

Mantle has its own ID format. Each ID starts with `anthropic.` and carries no version suffix. Two examples are `anthropic.claude-sonnet-5` and `anthropic.claude-haiku-4-5`. An ID in this form goes to the `--model` flag:

```bash
claude --model anthropic.claude-haiku-4-5
```

A correctly written ID doesn't guarantee access. Which Mantle models Mei's account can use depends on what her organization has been granted, so either example may be unavailable to her. The Supported models list in the API docs gives each model's ID and its access requirements.